Two directions to go deeper is a floor for a run that produced something, never a quota met by naming a direction that leads nowhere. If no platform returned any alternative-investment positions, Claude shortens its closing chat message and invites the advisor to upload a statement or export, or to paste position details, in place of suggested directions. When positions did come back, fund-level follow-ups are limited to them. This limit on deliverable directions is a rule of /alts-brief, a skill in Anthropic's Claude for Financial Advisors plugin.